**Q: When someone signs in to my connector's product with their Claude account, how do I tell that it's the same person who came last week?**

Look them up by the `sub` claim. Signing in with Claude (in beta) ends with a signed ID token from `auth.claude.com`, and that token holds the details that the person approved. One of them is the user identifier, carried in `sub`. Its value stays the same each time that person signs in through your OAuth app, the app that you create in the Claude Console. When a returning user selects **Continue with Claude**, your authorization server reads `sub` from the ID token and uses it to find their account. The stability holds per app: a different OAuth app gives the same person a different `sub`.